**Connection conditions for `gatewayInternalNetworks`**

`gatewayInternalNetworks` (Claude Code v2.1.268 or later) lists public IPv4 blocks that an organization uses for its internal network. Setting it extends `/login`: besides gateways on private addresses, a cloud gateway inside a listed block is accepted too. Two conditions apply to that extension. The connection to the gateway must be direct, and the machine's own address on that connection has to fall within the same block as the gateway.